In a pest-control advice app, the product designer wants a small "switched models here" divider in the transcript whenever `claude-fable-5-2` declines and a backup carries on. The app already uses server-side refusal fallbacks, the beta Claude API feature enabled by the `fallbacks` parameter.

The handover is recorded in `response.content`. For each model that ran and declined during that turn, there is one block with `type: "fallback"`, marking a switch point. Its `from.model` names the model that declined, and its `to.model` names the model that continued. In the TypeScript SDK:

```typescript
for (const block of response.content) {
  if (block.type === "fallback") {
    console.log(`${block.from.model} declined; ${block.to.model} continued`);
  }
}
```

One limit matters for the divider. Sticky turns, which the fallback model serves under sticky routing, carry no `fallback` block. A missing block therefore doesn't show that the primary model answered; the served-by signal is in `response.usage.iterations`.